A couple of minutes, or perhaps an hour, was how long a delegated agent could stay on task before its session drifted, by the account of Cognition's Silas Alberti, whose team tests the models behind the AI software engineer Devin. Handing one of those models five ideas to consider together made it lose track and become confused. Alberti was describing the models that came before Claude Fable 5.